**Q: I saw something called GovTribe among the Claude plugins on claude.com. What is it for?**

GovTribe is a plugin listed in the Claude marketplace on claude.com, and it is aimed at government contracting work. Its listing describes it as "Government contracting research, capture, pricing, and proposal workflows using the GovTribe MCP server." MCP stands for Model Context Protocol, and the GovTribe MCP server is what the plugin's workflows use.

The four kinds of work are spread across five skills: a deep-dive skill and a market-intelligence skill for research, a capture skill for assessing opportunities and pursuit decisions, a pricing skill, and a proposal skill. The marketplace page has an "Add to Claude" link for the plugin.